**Honestly, why do Agent Skills bother with three kinds of content? Couldn't everything just be Markdown prose?**

You could write it all as prose, but you would give up what the other two kinds do well. Because an Agent Skill lives as files on a filesystem, each type of content has its own strength:

- **Instructions** (Markdown such as `SKILL.md` or `FORMS.md`) give Claude flexible guidance.
- **Code** (executable scripts such as `fill_form.py` or `validate.py`) gives reliability. Claude runs it through bash for deterministic operations.
- **Resources** (database schemas, API documentation, templates, examples) serve factual lookup.

For a reporting Skill, that might mean the workflow goes in Markdown, a validation step ships as a script, and the table definitions sit in a schema file that Claude consults when it needs them.